**"You don't have permission to invite people to this channel"**

Slack can return this message when you run `/invite @Claude` to add Claude to a channel for Claude Tag. It means the channel or the workspace limits who can add people. There are two ways around it. Open **Channel details** → **Agents & apps** (called **Integrations** in some Slack versions), select **Add**, and pick **Claude**. Alternatively, ask someone who can add people to the channel to add Claude.